**RailCore: Indian Railways data inside Claude**

RailCore is a connector listed in the Claude marketplace on claude.com. It answers questions about Indian Railways within a Claude conversation, drawing on two kinds of data: live information and timetable information. Its listing covers train running status, station boards, trains between stations, seats, fares, coach position and PNR status (a PNR is the reference for a booking). It also offers saved trips and alerts.

Three questions about train movement show the typical use. A traveller can ask where a particular train is at this moment, which trains will leave a station over the next few hours, or which trains connect two places on a chosen date. The live position is not instantaneous: RailCore notes that it can trail by a few minutes, and each answer states when it was last updated, so the reader can judge how current it is.

Alongside text, RailCore presents results as cards in Claude. The cards display the live train on its route, the station board, the trains between stations, a seat calendar, the order of the coaches and the user's own trip.

The connector's role ends at information. RailCore is an independent service with no affiliation to IRCTC or to Indian Railways. It cannot book a ticket, cancel one or pay for one. A traveller who finds a suitable train through RailCore still makes the booking on IRCTC.